A QA tester wants to write sample messages that look like what Zoom sends to the team's chat bot, and he needs the shape of the data. The Zoom plugin, a partner-built Claude plugin, shows it in its Team Chat webhook guide. The body of a Zoom Team Chat webhook, the POST request Zoom sends when an event occurs, is JSON with two top-level fields:

```javascript
{
  "event": "bot_notification",  // Event type
  "payload": {                   // Event-specific data
    "accountId": "...",
    "toJid": "...",
    "cmd": "...",
    // ... more fields
  }
}
```

`event` names the event type, here `bot_notification`, which fires when a user messages the bot or uses a slash command. `payload` is an object of event-specific data such as `accountId`, `toJid` and `cmd`. Because the payload depends on the event, the tester needs a different sample for each event type.